You unchecked an agent while turning on risk detection in self-hosted Claude Managed Agents, and now you want its sessions reviewed too. The choice made during setup isn't final. Open the **Risk detection** page in the console on your server, click the ⋯ control labeled **More actions**, and pick **Select agents**, the option that changes which agents get reviewed.